Validate Plugin Marketplace Repository, a Plugins API endpoint for Claude Enterprise organizations, can be called with curl. This request checks whether the `main` branch of a public GitHub marketplace would synchronize into claude.ai, using an Admin API key with `read:plugins` or `write:plugins` as the bearer token:

```bash
curl https://api.anthropic.com/v1/organizations/plugin_marketplaces/validate_repository \
    -H 'Content-Type: application/json' \
    -H 'anthropic-version: 2026-10-21' \
    -H "Authorization: Bearer $ANTHROPIC_API_KEY" \
    -d '{
          "repository_url": "https://github.com/example-org/example-marketplace",
          "ref": "main"
        }'
```